**Q: My Claude Code `apiKeyHelper` script echoes "Fetching key..." before the key. Harmless, surely? It started failing after I updated.**

That line is a likely cause. From Claude Code v2.1.227 onward, a banner or log line printed together with the key makes the helper fail. Remove the message so the credential is the only output.

An `apiKeyHelper` is the command Claude Code runs to get your LLM gateway credential. Any shell command qualifies, as long as it writes the current credential to stdout and nothing else. Claude Code launches it through your system shell, which means that on Windows you can use either an executable or a PowerShell invocation. Check any tools that the script calls for banners of their own too.